A procurement lead at a retail chain receives a request from the web team for a platform to deploy the agents and apps they build with Claude. Her company already has a spending commitment with Anthropic, and she wonders whether it can count toward this purchase. For Vercel, it can. Vercel is available through the Claude Marketplace, and an organization with an existing Anthropic commitment can apply that commitment there. The condition is that the commitment already exists, as it does in her case. To proceed, she can use the "Request to buy" option on Vercel's Claude Marketplace listing, which also invites buyers to contact the team to find the right path for their organization.